**I keep seeing Similarweb mentioned as something you can add to Claude. What would I actually be able to do with it?**

According to its listing in the Claude marketplace, the Similarweb plugin lets you research any website or app using Similarweb's market intelligence data. The listing names four kinds of work: analyzing competitor traffic, uncovering top keywords, exploring audience demographics, and benchmarking performance across industries. All four are said to be available "through simple prompts," meaning you ask Claude a question in ordinary language. For example, you could ask about a competitor's traffic or about which keywords a rival brand ranks for.